Which project management tool does an organization use? During plugin customization, one suggested way to find out is to search "sprint" AND "tickets", to search "Asana" OR "Jira" OR "Linear" OR "Monday", and to look for task links and mentions of project boards. That approach is laid out in "Knowledge MCP Search Strategies", a reference of the cowork-plugin-customizer skill in the cowork-plugin-management plugin of Anthropic's knowledge-work-plugins repository.